**Where the AWS account, bucket name and region go**

Anthropic needs four values to identify an Amazon S3 bucket during registration for Enterprise Frontier Safeguards customer-owned storage, a beta feature. They are the provider type `aws`, the owning AWS account's 12-digit ID, the bucket's name and its region. In the Admin API request they become `type`, `account_id`, `bucket_name` and `region`, grouped in the object called `provider_config`, shown here as a Python SDK argument.

```python
provider_config={
    "type": "aws",
    "account_id": "111122223333",
    "bucket_name": "acme-claude-retention",
    "region": "us-east-1",
}
```